**How to set `presence` and `temporality` in clinical-note-extract**

Anthropic's clinical-note-extract skill (healthcare plugin, GitHub repository anthropics/healthcare) describes how a finding relates to the patient with three independent assertion axes: `presence`, `temporality` and `experiencer`. These steps cover the first two for a finding about the patient.

**Step 1: Start from the defaults.** A finding is `present`, `current` and experienced by the `patient` unless the note says otherwise. "Patient reports nausea." moves nothing.

**Step 2: Look for negation or hedging.** Words such as "denies", "no evidence of" and "afebrile" set `presence` to `absent`, as in "Denies chest pain." Hedges such as "possible", "cannot exclude", "?" and "borderline" set it to `possible`, as in "Possible pneumonia."

**Step 3: Look for time and condition cues.** Use `historical` for a past or resolved finding, signalled by "history of", "prior" or "s/p". Use `hypothetical` when the finding is conditional, anticipated, monitored-for, prophylaxis-for or rule-out.

**Step 4: Keep the two questions apart.** Rule-out and monitoring phrases change `temporality` and leave `presence` alone. The skill's example table codes them this way:

| note text | presence | temporality | experiencer |
|---|---|---|---|
| "Monitor for GI bleed." | present | hypothetical | patient |
| "Rule out PE." | present | hypothetical | patient |
| "for DVT prophylaxis" | present | hypothetical | patient |
| "History of DVT in 2018." | present | historical | patient |

**Step 5: Write only what moved.** The skill's assertion-classes reference says to set the axes that the note moves off default and omit the others. For "Rule out PE.", that means setting `temporality` alone.